**Sample policy: change control for custom Agent Skills on the Claude API**

**Scope.** These rules apply to every custom Agent Skill, meaning a directory with `SKILL.md` and any bundled files, that the company uploads through the Skills API.

**1. Names.** All teams use the same naming convention for Skills. A team does not adopt a separate style for its own Skills.

**2. Environments.** Production requests are pinned to a specific version of each Skill. Development and testing environments run the latest versions, so that changes are validated there ahead of promotion to production.

**3. Updates.** Each update to a Skill counts as a new deployment. It receives a full security review, regardless of whether earlier versions of the same Skill were approved.

**4. Promotion.** The full evaluation suite is run against a new version before that version is promoted. Running part of the suite does not satisfy this rule.

**5. Integrity.** Once a Skill has been reviewed, its checksum is computed and stored. The person or pipeline performing the deployment verifies that checksum at deployment time, confirming that the content going out is the content that was reviewed.

**6. Fallback.** The previous version of a Skill is kept available after a new one is promoted.

**7. Reversion.** If a new version fails evaluations in production, production is returned immediately to the last known-good version.

*Note on rules 6 and 7.* Reversion is possible only while a known-good version is still on hand. A team that discards the previous version of `sales-operations` on the day it promotes a new one has removed its own fallback and cannot carry out rule 7 as written.